`process_tool_calls` is the application-side helper in the example Python SDK agent loop for Claude's computer use tool, and it answers only computer use member calls. That suits the example, whose `tools` array declares only `computer_toolset_20260801`. The loop reads a turn with no answered calls as finished:

```python
tool_results = process_tool_calls(response)
if not tool_results:
    return messages  # No more tool use; task complete
```

If the request also declares other tools, such as bash and text editor, dispatch their `tool_use` blocks in the same pass.